`httpHookAllowedEnvVars` lists the environment variables that Claude Code HTTP hooks may use in request headers. With the Agent SDK, the option that carries it matters. If the list has entries and arrives through the `managedSettings` option, Claude Code ignores it. Pass a value like the one below through the SDK's `settings` option instead.

```json
{
  "httpHookAllowedEnvVars": ["MY_TOKEN", "HOOK_SECRET"]
}
```